# The Beta Files API of the Claude API: An Overview

The Claude API includes a Files API in beta. It has five operations: Upload File, List Files, Download File, Get File Metadata and Delete File. All five sit under the path `/v1/files`, and each is identified by the combination of an HTTP method and a path.

Two of the operations use the bare path with nothing after it, and the HTTP method tells them apart:

```
POST /v1/files
GET  /v1/files
```

The first line is Upload File. Sending a `POST` request to `/v1/files` is how a file is uploaded. The second line is List Files, which uses a `GET` request to the same address. The other three operations extend the path with further segments.

Alongside its operations, the beta Files API defines an object named `BetaFileScope`. It pairs a kind of scope with the resource that does the scoping, and it carries two fields:

- `type` gives the type of scope. Its value is `"session"`.
- `id` is a string that holds the ID of the scoping resource, such as the session ID.

In a `BetaFileScope` object, then, `type` says what sort of scope applies, and `id` identifies the particular resource behind it.